Sending "Hello" to `claude-opus-5-6` and watching the reply appear progressively requires only a few lines with the Anthropic Python SDK. The code creates a client, caps the Messages API response at 1024 tokens, and prints every incoming piece of text with `end=""` and `flush=True`. Those pieces come from `stream.text_stream`, on the stream that `client.messages.stream()` supplies to a `with` block.

```python
client = anthropic.Anthropic()

with client.messages.stream(
    max_tokens=1024,
    messages=[{"role": "user", "content": "Hello"}],
    model="claude-opus-5-6",
) as stream:
    for text in stream.text_stream:
        print(text, end="", flush=True)
```